**Skills on third-party platforms in Claude for M365**

Skills are reusable task recipes for Claude for Excel, PowerPoint, Word, and Outlook, and which ones you get depends on how the add-in is connected. Through a third-party platform such as Amazon Bedrock, Google Cloud Vertex AI, Microsoft Foundry, or an LLM gateway, Skills from your Claude settings aren't available. Three other kinds are: built-in skills, skills your admin provides, and skills you upload.